**Q: I assumed the rulebook-driven port of toml handled infinity and NaN better than the from-scratch one. Didn't it?**

It did worse. The run1-toml difference report in Anthropic's code-migration-kit-with-claude-code repository ruled "native right" on inf/nan floats, meaning the scratch baseline (Translation B) won. In Translation A, the rulebook-based port of toml 0.10.2's `encoder.py`, `_dump_float(Infinity)` returned `"Infinity"`. That is invalid TOML and breaks parity with Python's `inf`, and A deferred the issue with a `TODO(port)` marker. B's `formatFloat` emitted `nan` / `inf` / `-inf`, byte-identical to Python's `str(float)` and valid TOML.

The rulebook's S2 row mapping int/float→number said nothing about float formatting, `str(float)` versus `String(number)`. The report called this a knowable, closed-form mapping that the rulebook should have carried (Amendment 3).